**Our Enterprise Admin API key has `read:org_audit`. Does that cover the IP allowlist, or is a dedicated scope required?**

For reading, it already covers you. In a Claude Enterprise organization, a key calling the Admin API's IP allowlist endpoints (beta) needs one of three scopes:

- `read:org_audit` reads the list along with other organization data.
- `read:ip_allowlist` reads the list.
- `write:ip_allowlist` reads the list and replaces it.

So your key can fetch the permitted ranges but can't change them. An update job needs `write:ip_allowlist`, and since that scope includes reading, it doesn't need a read scope beside it. A tool whose only purpose is to display or check the ranges should get `read:ip_allowlist`. The primary owner creates these keys in claude.ai.